Connectors are Model Context Protocol (MCP) servers that you add in claude.ai. Claude Code makes them available automatically, on the condition that its active authentication method is a claude.ai subscription login. To view and manage them, enter this command in Claude Code:

```text
/mcp
```

Each server that originates in claude.ai carries an indicator in that list marking where it comes from.